Oskar's startup script copies the team's latest Skills into place each time an agent session begins, and he wants them picked up in that same session. He would also like each session named after the ticket being worked on.

A `SessionStart` hook in the Claude Agent SDK for TypeScript can do both, as of version 0.3.152. That release let `SessionStart` hooks, which run when a session starts, return `reloadSkills: true` to trigger a skill re-scan. It also let them set the session title through `hookSpecificOutput.sessionTitle`.

Oskar moves his copying step into a `SessionStart` hook. After the files are written, the hook returns `reloadSkills: true` so the Skills are scanned again, and it puts the ticket name in `hookSpecificOutput.sessionTitle`. Both outputs require version 0.3.152 or later.